**Telling finished Claude Academy courses from unfinished ones**

A member who finished a Claude Academy course has an Admin API enrollment marked `completed`, a final state. Someone who signed up but has neither begun a lesson nor taken a quiz on Claude Academy shows `enrolled`; beginning a lesson or taking a quiz gives `in_progress`, and leaving the course gives `withdrawn`. Because new values may be introduced by Anthropic, count an unfamiliar one as unfinished. All of these values appear in the enrollment's `status.type` field.